Suppose a refused Claude request is retried on another model whose cache already contains the prompt. The retry sends the credit token from the refusal, the token is redeemed, and the amount credited comes to zero. That outcome is part of how fallback credit, a Claude Platform beta, counts usage: redemption of a token does not guarantee a nonzero amount, and an already cached prompt is one example of why.